**I'd like Claude Duet to set up a monthly auto-payment for printer ink so I can stop thinking about it. How do I do that with Link?**

That isn't possible at present. Claude Duet can't make recurring payments with Link, Stripe's digital wallet. Link in Claude Duet handles individual purchases: you approve the amount in the Link app, and Claude Duet pays with a one-time card that works only for that purchase. You can still ask Claude Duet to reorder the ink when you need it and approve that order. Link is available only in Claude Duet, a research preview for Pro and Max plans in the US, and a US payment method is required.